**`invalid_request` compared with `unauthorized_client`**

`invalid_request` and `unauthorized_client` from the Claude Platform OAuth (beta) token and pushed authorization request (PAR) endpoints point at different culprits. The first blames a required parameter that is missing or invalid: no `state`, no PKCE challenge, or a `user_profile_id` that isn't an active user profile in your organization. The second says the app isn't set up for the request; it uses up no code and revokes no refresh token. If the revocation endpoint returns `unauthorized_client`, contact Anthropic support or your account team.